**Q: Which wildcards work in `paths` in `.claude/approvals.yml`? And can I write `infra/` to mean the whole folder?**

A: Claude Approvals refuses `infra/`, and a bare `infra` matches no file inside the folder. Write `infra/**` to match every file in it. The wildcards available in a rule's `paths` patterns are these:

- `*` matches any characters within one folder.
- `**` matches any number of folders, dot folders included, and has to be a whole segment, as in `**/*.go`.
- `{a,b}` matches alternatives.
- `[ab]` matches one character of a set.
- `?` matches any one character.

```yaml
  - purpose: "Infrastructure and Go code take two people."
    paths: ["infra/**", "**/*.go"]
    verdict: { claude: comments, seats: 2 }
```

Each pattern goes in double quotes.